**Seeing a whole procedure in one view**

A 42-page customer onboarding playbook can be too dense for anyone to navigate in real time, especially when it contains several paths that depend on data quality, integration capability, resources and deployment readiness. Converting the text into a flowchart makes such a process easier to follow and share. Claude does this conversion: in a chat, it works out where the decisions fall, which alternative routes exist and how volume spreads across them, then draws the process as one diagram.